**Q: Catch blocks in a Node MCP server: how should I tell the errors apart?**

Use type guards, which are runtime checks that establish what kind of value was caught before the code treats it as that type. The quality checklist for Node/TypeScript MCP servers in the mcp-builder skill, part of the anthropics/skills repository, says error handling should rely on proper type guards and names two examples: `axios.isAxiosError` and `z.ZodError`. The second comes from Zod, the schema library the guide uses for runtime input validation. That checklist belongs to the guide for v1 of the TypeScript SDK (`@modelcontextprotocol/sdk`), intended for projects that already depend on v1.